**`ant apply` on Amazon Bedrock**

`ant apply`, a command of the official Claude Platform CLI `ant`, manages agents and memory stores on Amazon Bedrock using the same files it uses elsewhere. Its requests go where the `beta:bedrock:*` commands go, which by default is `https://bedrock.{region}.amazonaws.com/anthropic`. Bedrock doesn't have skills, environments, vaults or deployments, so `ant apply` stops when it reaches one of them.